**We already use citations on the Claude API and love them. I was about to add a JSON schema to the same requests so the answers are easier to parse. Any catch?**

A big one: the request will be rejected. If citations are enabled and `output_config.format` is set, the Claude API responds with a 400 error. JSON outputs, which `output_config.format` turns on, hold the response to strict JSON schema constraints. Citations need something different, a response in which citation blocks are interleaved with text, and the two requirements conflict. Each request can use one feature or the other. If your goal is structured data with a citation for each value, Anthropic covers that task separately as "Get structured data with citations."